**`hostPattern` and GitHub Enterprise Server marketplaces**

A `hostPattern` is what an admin adds for a GitHub Enterprise Server (GHES) host when the organization has restricted the sources that Claude Code marketplaces can come from. A marketplace is a catalog that Claude Code installs plugins from. If you add one from a GHES URL and get a policy error, that restriction is the cause, and the fix is for an admin to add a `hostPattern` for the host.